One service uploads a document, and a second service using a different API key for the same workspace can cite its `file_id` in a Messages request. That sharing is convenient, and it carries a risk: an ID supplied from outside your system could point at any other upload in the workspace. Never accept file IDs from untrusted sources. The behavior follows from how the Claude Files API scopes files, which is to the workspace they were uploaded in.